**Upgrading the Claude Agent SDK to get checkpointing options**

Running `npm install @anthropic-ai/claude-agent-sdk@latest` brings a TypeScript project to the latest Claude Agent SDK, and `pip install --upgrade claude-agent-sdk` does the same for Python. This upgrade is the fix when file checkpointing options aren't recognized. An outdated SDK version is a possible reason that a project lacks the `enableFileCheckpointing` option, which tracks file changes during a session, or the `rewindFiles()` method, which restores the files.